Planning ethical organic discovery on Mastodon without scraping accounts, manufacturing trends or overclaiming fediverse reach is the task of one skill from Automations.app. According to its Claude marketplace listing, the skill also picks a hashtag set that is small and audience-relevant. It is called mastodon-hashtag-discovery-plan and ships in the Mastodon Posts Skills - Automations.app plugin.